**Q: A friend told me that if I share the project I built with Claude, it will get posted on Claude's social accounts. Is that how it works?**

Not quite. The Claude Community page invites people to share projects they have built with Claude so that the projects can be *considered* for a feature on Claude's social channels or marketing. Sharing puts a project up for consideration, which is different from a promise that it will be featured. The possible feature is also broader than your friend described, since it covers Claude's marketing as well as its social channels. To show work to other builders directly, the Claude Discord also offers project sharing.